A marketing agency's Slack administrator tidies up settings by pointing #design-review back at its workspace's defaults. Right away Claude stops answering in that channel, though nobody touched an on/off switch.

The cause is how the **Claude Tag version** setting works in Claude Tag, which runs `@Claude` in Slack. **New** runs Claude Tag, with bundles, skills, and custom instructions applied. **Inherit** uses the parent's value. Choosing **Inherit** clears the workspace's or channel's own setting entirely, so it also follows its parent for on or off. The agency's workspace was off, so the channel went off with it.

Turning on **Enable Claude Tag in this channel**, at the top of the channel's **General** tab, brings Claude back and routes the channel to **New**. **Inherit** isn't shown on the **Slack** page. These per-channel controls appear on the Enterprise plan and in some Team organizations.